Each listing on a real-estate brochure generator gets its own agent run. The developer wrote a cleanup script to wipe the working folder so that one listing's photos never turn up in the next run. They also want every run to know the house style.

In a Claude Managed Agents (beta) cloud environment, each session gets its own isolated Linux container, and sessions do not share filesystem state. Files left by one listing's session are not on the next session's filesystem, so the script is not needed for that purpose.

A house-style file saved to disk will not carry over either. What sessions can share is a memory store: sessions that attach the same memory store share it. The developer attaches one store for house style and keeps listing-specific material out of it.